A platform lead is moving his team's terminal scripts to a cloud provider and is comparing Google, AWS and Microsoft. One script runs `ant beta:worker`, a beta command of `ant`, the official Claude Platform CLI. He wants to know which of the three clouds will keep that script working.

None of them will. The `ant beta:worker` command is not supported on Claude Models on Google Cloud (Anthropic managed), on Claude Platform on AWS, or on Claude in Microsoft Foundry. Switching among the three doesn't help, so he leaves that script out of the migration.

Before running it on any machine, he checks that cloud credentials aren't the active ones:

```sh
ant auth status
```

`ANTHROPIC_API_KEY`, an auth token or a profile named with `--profile` takes precedence over all three cloud setups.